A product changelog at a known address, or a whitepaper published as a PDF, can be pulled into a Claude conversation in its entirety so that the answer draws on live web content. Claude Platform provides this through web fetch, a tool with stable status. The deployment setting decides whether it is appropriate. Mixing input that cannot be trusted with sensitive data opens a path for data exfiltration once Claude can request URLs, so web fetch should be confined to trusted environments or to work on non-sensitive data.